**What permissions should the Claude Tag IAM role have? Also, if I raise the role's maximum session duration, will Claude's credentials last longer?**

Attach a least-privilege permissions policy that covers the work Claude will do in AWS. You don't need to add anything for the check that verifies the connection, because it needs no permissions.

Raising the maximum session duration won't extend anything. Each time Claude Tag signs in to the role, it gets temporary credentials that last 1 hour, the AWS default. Claude doesn't ask for a different length, and the role's maximum session duration setting doesn't change this. To end access before the hour is up, stop new sign-ins first and then revoke the role's active sessions in IAM.